**Internal use and Customer use: answer by real use**

**Internal use** and **Customer use** are the two answers a Claude Platform company can give for each organization during Enterprise Frontier Safeguards (EFS, beta) setup. The answer has to match the organization's real use, judged by the definitions in the EFS setup guide. Work out every organization's answer before opening the setup flow, since the company can't reverse **Customer use** itself once it has been selected.